**Q: I heard the Claude Customer Support Agent isn't tied to a single Claude model and I can extend the list myself. True?**

True. The Claude Customer Support Agent quickstart in anthropics/claude-quickstarts supports multiple Claude models, and the available ones are defined in the `models` array in `ChatArea.tsx`, typed as `Model[]`. The README shows it with two entries:

```typescript
const models: Model[] = [
  { id: "claude-haiku-4-5-20251001", name: "Claude Haiku 4.5" },
  { id: "claude-sonnet-4-6", name: "Claude Sonnet 4.6" },
  // Add more models as needed
];
```

Claude Haiku 4.5 uses the ID `claude-haiku-4-5-20251001`, and Claude Sonnet 4.6 uses `claude-sonnet-4-6`. To offer another model, add an object with its `id` and `name`.